**Q: When someone has to pick tables or HTTP methods in a data-explorer playground, my understanding is that they click cards or chips rather than type names. Have I got that right?**

That's correct. The data-explorer template of the Playground plugin for Claude Code, which shapes interactive HTML pages for building queries, APIs and pipelines, matches each kind of decision to a control. For selecting from available items, it recommends clickable cards or chips, and its examples are table names, columns and HTTP methods. Features that are simply on or off get a different control, a toggle. The template's examples of toggled features are "show descriptions" and "include header".